A subtitle studio's editor has three panes: commentary for the translator, a live activity line, and a history of changes to files. Claude shifts timestamps in subtitle files using the Claude API code execution tool, and the developer currently guesses from the wording which pane each piece of the response belongs in.

Guessing is unnecessary, because the response is made of interleaved blocks whose types say what they hold. Claude's explanation arrives in `text` blocks, which feed the commentary pane. What Claude is doing appears in `server_tool_use` blocks, which feed the activity line. Results of file operations arrive in `text_editor_code_execution_tool_result` blocks, which feed the file history; these come from `text_editor_code_execution`, the part of the tool that creates, views and edits files. Output from shell commands has its own type, `bash_code_execution_tool_result`.